**What a Claude Tag thread locks in**

A Claude Tag thread in Slack fixes its skills, plugins, and custom instructions at the moment it starts, and it keeps that set while it runs. Connectors, which give Claude reach into an organization's systems, and domain rules behave differently: they are enforced on each request, so one that an admin adds mid-thread works in a thread already running. A new thread picks up every kind of change. After a configuration change, start a new top-level thread.